**Q: Code execution and bash both run code. Where does each one run, and who decides what it can touch?**

On the Claude API, the code execution tool runs server-side, so you have no client-side sandbox to manage. The bash tool is client-executed, and so is the text editor tool that usually accompanies it. Client-executed means your application carries out the calls, so it controls which files and commands are accessible.

That control matters when a text editor + bash agent operates on untrusted code. In that case, pair the tools with two safeguards: a constrained working directory, which limits where the agent works, and a command allowlist, which limits the commands it can run to those you have approved.